Early in a chat, a user tells Kwame's event-planning agent that the venue must seat 200 people. Several turns later the agent hands the venue search to a helper, and the helper returns rooms for 40. Kwame assumes that something dropped the earlier message.

Nothing was dropped. His helper is a sub-agent in Anthropic's Agent SDK for Python, and a sub-agent has its own isolated context window. The main agent sees the conversation history, but the sub-agent sees only the prompt passed to the `Task` tool:

```
Task(subagent_type="...", prompt="...")
```

If the seating requirement isn't in that prompt, the helper never learns of it. Sub-agents are the main agent's workers: each is spun up on demand, runs to completion, returns one answer and is discarded. The fix is to have the main agent include the needed details in the `Task` prompt.